**The `<investigate_before_answering>` prompt block**

`<investigate_before_answering>` is the tag around Anthropic's sample prompt for minimizing hallucinations in agentic coding. Claude's latest models (current models include Claude 4.6 and later) are already less prone to hallucinate, and this block encourages grounded answers further:

```text
<investigate_before_answering>
Never speculate about code you have not opened. If the user references a specific file,
you MUST read the file before answering. Make sure to investigate and read relevant
files BEFORE answering questions about the codebase. Never make any claims about code
before investigating unless you are certain of the correct answer - give grounded and
hallucination-free answers.
</investigate_before_answering>
```